Marta maintains the backend of a library's catalogue system. She heard colleagues praise their test evaluations, so she points Claude at her database migration scripts and asks for a TestDino audit. The request is explicit, yet the files contain no Playwright code. The `testdino-audit` skill in the TestDino plugin covers this exact mismatch. When a user names TestDino but the target is not Playwright code, the skill tells Claude to do two things: explain that the TestDino audit flow is for Playwright automated tests, and offer a normal review instead. The reason lies in the skill's scope, since it instructs Claude to keep the flow centered on Playwright automated test code. Naming TestDino is therefore not enough to trigger the audit tools. Marta should expect an explanation of the limit and an offer to review her scripts the ordinary way.